A credential for onboarding calls replaces the admin sign-in before a platform adds its first end customer to Enterprise Frontier Safeguards (EFS, in beta) on Claude Models on Google Cloud (Google managed). The platform unsets `ANTHROPIC_AUTH_TOKEN` and leaves the admin profile, then either signs in with the CLI to its default workspace or uses another onboarding credential. The standard onboarding steps that come next fit a new end customer who uses the platform's product and the platform's bucket. Anyone else, such as a customer who needs their own bucket, is handled as a special case.